Oleg deployed a configuration change to move his game studio's plugin catalog to a new repository. A day later, the artists' plugins still work, yet none of them reflect the new repository's contents. Nothing seems to have moved.

One cause to check in Claude Desktop on 3P is an invalid entry. The `allowedPluginMarketplaces` setting lists the plugin marketplaces (`marketplace.json` catalogs of Claude plugins) that Claude Desktop fetches. If Claude Desktop drops an entry in that list as invalid during a move made with `expectedName`, the move waits. The plugins already installed from the old source keep loading until the administrator fixes the entry.

Oleg therefore reviews the entries in `allowedPluginMarketplaces`, corrects the invalid one, and deploys again. This case differs from a device that can't fetch or rejects the new source, where that marketplace's plugins stop loading and the **Plugins** page shows a banner.